Deepgram, a North American software startup that makes speech models, rebuilt its own engineering on Claude in an effort it calls DG2. Among the outcomes listed in Anthropic's case study of the company was faster onboarding. New hires got up to speed in hours and days, not weeks, and the case study described this change as company-wide.